`rtms.onWebhookEvent` is the entry point of the JavaScript SDK quick start in the zoom-rtms skill, from the partner-built Zoom plugin of anthropics/knowledge-work-plugins. It receives Zoom Realtime Media Streams (RTMS) webhook events; the code keeps the three start events, creates a client, registers handlers and joins. The SDK handles all WebSocket connections automatically and accepts both `meeting_uuid` and `session_id` transparently.

```javascript
import rtms from "@zoom/rtms";

const RTMS_EVENTS = ["meeting.rtms_started", "webinar.rtms_started", "session.rtms_started"];

rtms.onWebhookEvent(({ event, payload }) => {
  if (!RTMS_EVENTS.includes(event)) return;

  const client = new rtms.Client();

  client.onAudioData((data, timestamp, metadata) => {
    console.log(`Audio from ${metadata.userName}: ${data.length} bytes`);
  });

  client.onTranscriptData((data, timestamp, metadata) => {
    const text = data.toString('utf8');
    console.log(`${metadata.userName}: ${text}`);
  });

  client.onJoinConfirm((reason) => {
    console.log(`Joined session: ${reason}`);
  });

  client.join(payload);
});
```